**For numeric columns I expect /explore-data gives the usual min, max and average and stops there. I'd have to ask for percentiles separately, right?**

Percentiles are already included. For numeric (metric) columns, the /explore-data skill in the data plugin of anthropics/knowledge-work-plugins lists these checks:

```
min, max, mean, median (p50)
standard deviation
percentiles: p1, p5, p25, p75, p95, p99
zero count
negative count (if unexpected)
```

So beyond min, max and mean, the profile has the median, the standard deviation and six more percentiles from p1 to p99. It also counts zeros, and it counts negative values when negatives are unexpected for that column.